Fast mode rates for Claude are a multiplier on standard rates. That multiplier covers the full context window, so it also applies to requests with more than 200k input tokens. Two further adjustments stack on the result: the prompt caching multipliers and the data residency multiplier are both applied on top of fast mode prices. Fast mode is the faster-output option selected with `speed: "fast"`.